**Q: Our long-running agent keeps missing the bar in evals, even on the newest Claude Opus with effort raised. Next stop Claude Fable 5.2? Anything to look at first?**

Yes, that is one of the cases Claude Fable 5.2 is meant for. It fits demanding reasoning, long-horizon agentic work, and workloads where evals on the newest Claude Opus model at higher effort still fall short.

Before sending it any traffic, look up its data retention requirements. Some Claude models have them, Fable 5.2 among them, and the check belongs ahead of the trial, for this model or any other you are considering. Once that is settled, run Fable 5.2 on your own tasks and compare it with your Opus results on score and on cost per completed task.